A release engineer has an Ed25519 signing key in Google KMS and has enabled Application Default Credentials with `gcloud auth application-default login`. He has to put a verification file on the company website to publish to the official MCP Registry (currently in preview), yet he has no idea what text belongs in it.

The HTTP login command for Google KMS answers that, and he runs it twice:

```bash
mcp-publisher login http google-kms --domain="${MY_DOMAIN}" --resource="projects/${MY_PROJECT}/locations/global/keyRings/${MY_KEYRING}/cryptoKeys/${MY_KEY_NAME}/cryptoKeyVersions/1"
```

The first attempt shows the public key as an "Expected proof record":

```text
v=MCPv1; k=ed25519; p=${PUBLIC_KEY}
```

He copies that line into `./mcp-registry-auth` and hosts the file at `/.well-known/mcp-registry-auth` on the domain. Once it is being served, a second run of the identical `mcp-publisher` command logs him in.